While reviewing Claude's Slack settings for a university research office, Gareth finds an entry he doesn't remember typing into the list of channel names Claude joins automatically. His co-administrator insists she never opened that screen and only set up a rule for the `grant-` channels elsewhere.

Both of them are right. In Claude Tag's admin settings, a channel rule added with **Add a channel rule…** on the **Channels** tab also shows up as a row in the **Auto-join channels** table. That table is in the **Channels** group on the **Advanced** tab of the **Slack** page and of each workspace's page under **Claude's access > Channels**.

Gareth should check before deleting it. Removing a pattern row also detaches the row's bundles (organization-level sets of credentials) and the environment the rule sets. Editing a row's patterns or bundles needs an Owner of the Claude organization.